**Our bootstrap server accidentally sent a string where Claude Desktop expects a boolean. Does the app just skip that key?**

Not necessarily. A bootstrap server is the HTTPS endpoint you host that returns each user's Claude Desktop configuration as JSON. When one of its keys carries an invalid value, such as a value of the wrong type, the app can substitute a restrictive value. An invalid `isLocalDevMcpEnabled`, for instance, counts as `false`, so a typo can switch a restriction on.

Two values are exempt from this treatment. A `null` and an empty string both count as unset, not as invalid. To see what happens with a particular key, look for its `x-whenUnreadable` annotation in the published bootstrap response schema.